`usage.iterations` is where to look for a `fallback_message` entry after each response on a Claude message thread that uses server-side `fallbacks`. Message threads are a Messages API beta (header `message-threads-2026-08-12`) that stores a conversation on the server, and a thread keeps one model. A response with that entry is therefore not stored. To carry on, send a new create request containing the full conversation, including that response and your next message, and keep the server-side fallback beta header on it. The SDK's thread helper performs this step for you.